Line diagnostics at a broadband provider need about five minutes per customer. The technicians' assistant exists twice, as a Go service and as a Java service, and both should let Claude sit idle until a diagnostic finishes instead of asking for it over and over.

The fit is async tools on the Claude Messages API, which need no beta header. The service marks the diagnostic call `"running"`, sends the result later, and declares the wait tool that Claude calls when nothing else is left to do. Go and Java both wrap that tool in a variant of their tool union type.

Go, as an element of `tools`:

```go
{OfWaitTool20261101: &anthropic.WaitTool20261101Param{MaxWaitSeconds: anthropic.Int(600)}}
```

Java:

```java
ToolUnion.ofWaitTool20261101(WaitTool20261101.builder().maxWaitSeconds(600L).build())
```

Java takes the seconds as a long, hence `600L`, and Go wraps them in `anthropic.Int`. The service does the waiting and answers the wait call.